**Surely the deprecations page only lists models that are on their way out? Claude Fable 5.1 still works for me, so I never bothered looking there.**

The title is narrower than the contents. "Model deprecations" on Claude Platform gives lifecycle status and retirement commitments for every Claude model, which means Claude Fable 5.1 (`claude-fable-5-1`) is covered even though you can still call it. The address is https://platform.claude.com/docs/en/about-claude/model-deprecations.

There's good reason to look. Claude Fable 5.1 is a legacy model with the status Active (legacy), and its retirement comes not sooner than September 1, 2027. Claude Fable 5.2 is the current Fable model, and Anthropic suggests that you consider migrating to it.